**Finished the Idira SWA setup, ran the sample, got a nice hello back from Claude. But the Authentication events tab is empty. Is it just slow to update?**

An empty tab alongside a successful reply means the Anthropic SDK authenticated with some other credential, so your Workload Identity Federation setup was never exercised. The **Authentication events** tab in the Claude Console lists your workload's token exchanges, and a federated call through Idira Secure Workload Access (SWA) should show one.

Remove the two credential variables from the workload's environment and run the call again:

```bash
unset ANTHROPIC_API_KEY
unset ANTHROPIC_AUTH_TOKEN
```

Count the setup as working when Claude replies and the tab shows a successful exchange.